"Choose the right template from `templates/`," say the remote instructions that Kwame's invoicing assistant has loaded, but his model has no tool that shows what the folder contains.

The host guidelines of SEP-2640, the Model Context Protocol (MCP) Skills Extension (created 2026-04-23, status Final), handle this when the server providing the skill (a directory containing `SKILL.md`) declares `directoryRead`. The host then SHOULD surface directory navigation to the model. A call to the host's resource-reading tool, `read_resource`, that targets a directory resource (`mimeType` `inode/directory`) can be routed to `resources/directory/read` and return the children:

```json
{
  "jsonrpc": "2.0",
  "id": 7,
  "method": "resources/directory/read",
  "params": {
    "uri": "skill://pdf-processing/templates"
  }
}
```

If Kwame instead mounts each server's `skill://` namespace as a virtual path, an `ls` of a mounted path becomes the same call. The method is optional, so he must check for `directoryRead` first.